**Design note: running Managed Agents on Claude Platform on AWS**

Claude Platform on AWS is operated by Anthropic and should be designed against as if it were the first-party Claude API. Amazon Bedrock's feature restrictions are not relevant to it. For Managed Agents, exactly three behaviors differ from first-party, and each one affects the architecture.

*Unattended run time.* A session running autonomously, meaning with no user events arriving, can go on for 6 hours at most. After that it needs reauthentication. Any user-role event lets the session continue, so a design with long unattended work needs some component that can send one.

*Memory stores.* Availability depends on the kind of environment. A session on a self-hosted environment cannot attach a memory store, and the attempt is refused when the session is created. On a cloud environment, memory stores attach in the normal way. An agent that depends on a memory store therefore belongs on a cloud environment.

*Worker credentials.* Self-hosted workers authenticate either with IAM/SigV4 or with an AWS-Console API key, plus the managed policy `AnthropicSelfHostedEnvironmentAccess`. Console-generated environment keys are not usable against the AWS endpoint, so a worker deployment built around them has to change its credentials.

These points combine when choosing an environment. Going self-hosted means giving up memory stores and setting up AWS-side authentication for the workers. Going cloud keeps memory stores. The 6-hour limit on autonomous running has to be planned for separately from that choice.